**Q: What's the advisor entry in a Claude Managed Agents roster for, and how is it billed?**

An advisor, declared as `{type:"advisor", model}`, is a model that the session's primary thread consults mid-turn for strategic guidance, such as planning, getting unstuck or reviewing before finishing. A roster can have at most one, and it can be the only entry. It must be at least as capable as the agent's own model, or the request returns a 400.

It is not a roster agent: the coordinator can't message it, and roster agents can't consult it. Each consultation runs as a short-lived `anthropic.advisor` thread billed at the advisor model's rates, and a failed consultation never fails the turn.